The tools check in a code-based cost profile of a Claude API application examines tool schemas, the definitions of the tools that a request offers to the model. It has two questions. The first is a count: how many tokens do the schemas take up? The second is about need: does every request require every tool? The answers come from reading the application's request-building code.